Switching a TypeScript request from automatic to manual prompt caching on the Claude API changes how the system prompt is written. Before the switch, the prompt is a bare string and `cache_control` is a top-level request field. Afterward, the prompt text moves into an object with `type: "text"`, `text` and `cache_control`, and that object is wrapped in an array. The parameter being reshaped from string to array of text blocks is `system` on `client.messages.create`.

```typescript
system: [
  { type: "text", text: "You are an expert on this large document...", cache_control: { type: "ephemeral" } },
],
```